FlyBest Hotels — AI Travel Booking is a plugin that appears in the Claude marketplace on claude.com. Its job is hotel search and booking: a person planning a trip can use it to look for hotels and then book one. The plugin's marketplace listing describes it as "Free to use," which is the listing's own statement about what the plugin costs.